**Which stop reasons let me just show the reply and move on?**

Two of the Claude API's `stop_reason` values mark a stopping point with no follow-up action attached. `end_turn` means Claude finished its response naturally. `stop_sequence` means generation hit a custom stop sequence. They differ in cause: in the first case Claude reached its own end, and in the second a custom sequence ended the generation.

With the Anthropic Python SDK, both can share a branch:

```python
if response.stop_reason in ("end_turn", "stop_sequence"):
    text = next((b.text for b in response.content if b.type == "text"), "")
    print(text)
```

Keep the other five values (`max_tokens`, `tool_use`, `pause_turn`, `refusal` and `schema_enforcement_failed`) out of that branch, since each of them calls for its own handling.